# Onboarding note for engineers: Claude Code and our inference hook

Our Claude Enterprise organization uses Inference hooks. Before a governed request reaches the model, Anthropic sends the transcript to our AI security server, which allows or denies it. Here is how that touches engineering work.

**Checked by our server**

- Your Claude Code conversations
- A review you run locally in Claude Code with `/code-review`
- The Claude Security plugin in Claude Code
- A session you open to fix a Claude Security finding
- What you type or upload when creating a smart report

**Never sent to our server**

Some features that Anthropic runs make their own model calls, and we see only the results, not the transcripts. They include Code Review (research preview) on GitHub pull requests, Claude Security hosted scans (beta) of connected repositories, and the calls that build smart reports. Claude Approvals (beta) belongs here too. It evaluates GitHub pull requests and runs the custom classifiers that repositories define, and the pull request content, classifier prompts and tool calls in those calls are not sent.

Separately, Claude Platform organizations (API access through the Platform) are out of scope, and the feature is not available on Amazon Bedrock or Google Cloud.

**If Claude Code shows a denial**

1. Run `/rewind`.
2. Select the prompt that first brought the content in, which may be earlier than your last one.
3. If asked, select **Restore conversation**.
4. Edit or clear the prompt that returns to the input field.

To start over instead, run `/clear`.